**Worked example: a batch-to-streaming proposal in Claude Cowork**

A tech lead wants to move an event pipeline from batch to streaming and needs an RFC, a design proposal for review. She follows Claude Academy's "Write the design doc or RFC" use case, an engineering task of around 10 minutes in Claude Cowork.

First she gathers `rfc-template.md`, her notes in `notes-streaming-migration.md` and `current-pipeline-diagram.png` in a folder named `RFCs / 0087-streaming-events`. Related past RFCs would go there too. She points Claude at that folder and sends this prompt:

```
Write a design doc for moving our event pipeline from batch to streaming. Look up prior art and architecture constraints, then draft the proposal in our RFC template: problem, goals and non-goals, two or three approaches with trade-offs, the recommendation, and open questions. I'll fill in the parts only I know.
```

Each phrase has a job. "Look up prior art" sends Claude through the wiki and earlier RFCs, so the document cites what the team has already tried. "Two or three approaches with trade-offs" produces an honest comparison table; without that demand the draft could become a sales pitch for the first idea. "In our RFC template" makes the sections and headings match the ones reviewers expect. The last sentence divides the labor: Claude takes structure and lookup, and the tech lead keeps her time for the judgment call.

Claude writes the draft, the alternatives table and the diagram back to the same folder. The result is a structured proposal with prior art and trade-offs in place, ready for her to add what only she knows.